For some controls in Security posture, the claude.ai page that compares Claude settings with Anthropic's recommendations, a result exists without anyone recording a statement. The current value is checked automatically against the recommended value, and that check supplies the result as long as no attestation (a person's recorded statement about the control) is in effect. Controls that work this way, `sso_enabled` among them, are called automatic controls.